**Mid-rotation of our CA and now a compromise check. Which fingerprints count?**

*We began replacing the certificate authority on our Claude Enterprise MCP tunnel, got halfway, and then had an incident. I've listed what the fingerprint command prints.*

Your list may be one short. The tunnel's proxy can use an old certificate authority (CA) that the command doesn't print. Add the old fingerprint from your records when both of these hold:

* A CA replacement failed or isn't finished, or a CA was lost.
* A proxy, including one on an added host, might still serve the old server certificate.

The Owner helps with this step and then compares the list with **Certificates**. Getting it right matters, because revoking a CA makes requests fail immediately on any install that still uses it.